Whether an organization manages its Claude Code plugins centrally or a developer has installed some locally, those plugins behave the same on the desktop as in the terminal. Anthropic describes this as parity with CLI (command-line) plugins, and it came to the Claude Code desktop app with the redesign released on April 14, 2026.